**Zoom Events API: base URL and path prefix**

The Zoom Events API is served from the base URL `https://api.zoom.us/v2`, according to the Events reference file of the partner-built Zoom plugin in Anthropic's `knowledge-work-plugins` repository. Its endpoints for events, files and hubs all begin with the path prefix `/zoom_events`. Three paths from the inventory show the pattern:

```
GET  /zoom_events/events
POST /zoom_events/files
GET  /zoom_events/hubs
```

These list events, upload an events file and list hubs, in that order.